Knitting patterns arrive as PDFs at a craft marketplace, where a script estimates their size from page count and is often far off. Claude's token counting endpoint measures the document itself. With the Python SDK, open the file in `"rb"` mode, base64-encode it, and pass it in a user `document` block:

```python
import base64
import anthropic

client = anthropic.Anthropic()

with open("/path/to/document.pdf", "rb") as pdf_file:
    pdf_base64 = base64.standard_b64encode(pdf_file.read()).decode("utf-8")

response = client.messages.count_tokens(
    model="claude-opus-5-6",
    messages=[
        {
            "role": "user",
            "content": [
                {
                    "type": "document",
                    "source": {
                        "type": "base64",
                        "media_type": "application/pdf",
                        "data": pdf_base64,
                    },
                },
                {"type": "text", "text": "Please summarize this document."},
            ],
        }
    ],
)

print(response.json())
```

The result is one estimated total for the PDF plus the text prompt, for example `{ "input_tokens": 2188 }`. Base64 is required because this endpoint does not support `url` or `file` document sources, and the Messages API's PDF requirements still apply.